DNS cache privacy was the reason that `ipconfig /displaydns` and `Get-DnsClientCache` lost their auto-allow status in Claude Code. Alongside that change, a permission bypass through a trailing `&` background job was fixed as part of hardening PowerShell tool checks, and `.husky` joined the directories protected in acceptEdits mode. All of these shipped on April 1, 2026, in version 2.1.90.